# Decision guide: is an Enterprise Frontier Safeguards feature approved for this customer?

A Claude API user profile, the record of an end-user or company that a platform serves, reports its standing in Enterprise Frontier Safeguards in `programs.efs`. The `programs` field is present when the request sends no user-profiles beta header. Work through four questions in order.

**1. Where did the profile come from?** A list of user profiles does not report this program and shows `efs` as `null` for everyone. Retrieve the individual profile before drawing any conclusion.

**2. Is `efs` still `null` after retrieval?** Then the platform's attestation for the program is not in place on this profile, and the entity has not applied. Either of those conditions would give the field a value.

**3. What does `efs.status` say?** This is Anthropic's decision on the entity.

- `pending` means the decision is awaited.
- `active` means Anthropic approved the entity for the program.
- `rejected` means Anthropic declined the entity or removed it from the program.

An `active` program status does not approve any single feature, so continue.

**4. What does `efs.features` say about the feature you need?** The map uses these keys:

- `data_retention_exemption` covers use of models that normally require data retention, without the data being retained.
- `cmek` covers customer-managed encryption keys.
- `storage` covers customer-owned storage.

Each feature that your organization may read has a key, approved or not. If the key is missing, do not conclude that the feature is inactive. If its `status` is `inactive`, the entity is not approved to use it. If it is `active`, Anthropic has approved the entity, but setting the feature up or switching it on is a separate step. Skip any key you do not recognize, since Anthropic may add features.